**`input_transformations` is missing from every response. Good news?**

*Auditing whether our harness edits history. The field never shows up in Claude's responses through our gateway, so I was about to close the ticket.*

Keep it open. `input_transformations` is where a Claude response reports replayed `thinking` blocks that were dropped, and the field exists only when the request carries the `thinking-binding-controls-2026-08-01` beta. Without that beta, drops happen silently, so an absent field tells you nothing about whether the history is clean.

Verify that the beta name actually reaches the platform. A gateway has to forward your `anthropic-beta` values, Google Cloud reads only one such header, and Amazon Bedrock's InvokeModel API wants the name in the body's `anthropic_beta` array. Rerun the audit once the beta arrives.